"The Founder's Playbook: Building an AI-Native Startup" is an Anthropic guide that treats a startup's early life as a series of stages, each with something different to prove. It describes the MVP (minimum viable product) stage as the point where a founder proves that the product deserves to exist. The Launch stage that follows shifts the test from the product to the business, which now has to prove that it deserves to grow.